**I keep seeing short paths like `POST /invites` for sensitive Admin API requests. What's the full URL?**

Put `https://api.anthropic.com/v1/organizations` in front. Sensitive actions, the Admin API requests in a Claude Console organization that can change access, weaken protections, or move data, live under that base. The invite request therefore expands to:

```
POST https://api.anthropic.com/v1/organizations/invites
```

One sensitive action breaks the pattern. The request that sets Google Cloud encryption keys or buckets for a single user profile is not under `/v1/organizations` at all, and its path starts with `/v1/user_profiles`:

```
POST /v1/user_profiles/{user_profile_id}/providers/google/data_controls
```

If your client code adds the organizations prefix automatically, skip it for that request.